Dr. Okafor runs a translational research group and has a short meeting slot to tell her staff what Anthropic's life sciences collection for Claude Code currently offers. She wants the complete list.

The Life Sciences Marketplace for Claude Code, in the GitHub repository anthropics/life-sciences, lists four available skills, which are domain-specific workflows that extend Claude's expertise:

- Clinical Trial Protocol (`clinical-trial-protocol@life-sciences`), for generating FDA/NIH-compliant trial protocols for medical devices or drugs.
- Scientific Problem Selection (`scientific-problem-selection@life-sciences`), for choosing research problems and making strategic decisions.
- Clinical Trial Forecast (`clinical-trial-forecast@life-sciences`), for estimating the probability that a registered trial meets its goal. It runs in Claude Science.
- Binder Gauntlet (`binder-gauntlet@life-sciences`), for validating de novo designed protein binders, with results that are all computational predictions.

Two of the four concern clinical trials, one concerns research strategy, and one concerns protein binders.